**New admin here. Our plugin marketplace installs fine without a pin, so is there any real reason to add one?**

Yes: a pin gives you approval over each version. When a marketplace entry in Claude Desktop on 3P has `installationPreference` set to `"auto_install"` or `"required"`, its plugins land on every device and users are never asked. Those plugins' hooks and programs then run on the devices. If the entry is unpinned, anyone able to modify the marketplace, or whoever operates its server, chooses what runs across your whole fleet.

A pin fixes the exact version that devices get, so you can approve a version before it reaches them. Use a full commit SHA in `ref` for a git marketplace, or `manifestSha256` for a `url` marketplace.